**A cost that is absent from Claude API cost reports**

When the total computed from `cost_report` is treated as an organization's whole Claude API spending, one category can be overlooked. The cost endpoints of Anthropic's Usage & Cost Admin API exclude charges that come under a separate billing model, namely those for Priority Tier. Organizations on Priority Tier should not expect to find those costs in the returned data.